One trigger of the `claude-api` Agent Skill, Claude's reference for the Messages API and Claude Managed Agents (beta), is a file edit that touches Claude itself. The skill activates automatically when you add, modify, or tune a model reference or any of these Claude features:

- prompt caching
- adaptive thinking
- compaction
- tool use
- batch
- files
- citations
- memory